For local testing, the developer of a sports-recap generator configured a test identity provider to emit unsigned tokens, and staging signs them with a shared secret. `auth.claude.com` refuses both kinds.

The cause is the signing algorithm. In Claude Platform OAuth (beta; behavior can change), the client assertion, a JWT from the app's identity provider that authenticates the app, must use one of nine algorithms: `RS256`, `RS384`, `RS512`, `ES256`, `ES384`, `ES512`, `PS256`, `PS384`, or `PS512`. Workload Identity Federation uses the same list.

`auth.claude.com` rejects anything else. That covers `none`, which the unsigned tokens declare, and the HMAC algorithms `HS256`, `HS384`, and `HS512`, the family that staging's shared secret belongs to. He reconfigures both identity providers to sign with `ES256`.